**I assume `/seo-audit` in Anthropic's marketing plugin checks robots.txt and sitemaps and also suggests schema markup. Correct?**

Yes, it does both, as two items on its technical checklist. Under crawlability, the `/seo-audit` skill has Claude review the robots.txt configuration, whether an XML sitemap is present and accurate, canonical tags, and how noindex/nofollow are used. Under structured data, it has Claude look for opportunities to add schema markup, and it lists FAQ, HowTo, Product, Article, Organization and Breadcrumb as the types to consider. The marketing plugin that contains this skill lives in the anthropics/knowledge-work-plugins repository on GitHub.